The ownership check in a Claude Managed Agents (beta) `limited` sandbox migration compares two IDs. Get the first by calling the Claude API with the key from outside the sandbox and reading the `anthropic-organization-id` response header. Get the second, the Organization ID of the session's organization (the one that runs the session), from Organization settings in the Claude Console. A mismatch means another organization owns the key, unless that organization is on your trusted organizations list. This method is for keys other than Claude Code routine tokens, which must not be tested because a valid request starts a run.